The manager of a toy store with several hundred listings would rather approve one big update and be finished. She asks why she has to keep saying yes.

In Anthropic's Small Business plugin, the `seo-ai-visibility` skill's catalog refresh applies changes in batches of 20 to 25 products, and every batch gets its own yes from the owner. Before the first batch, Claude shows three full before-and-after examples and gets agreement on the pattern.

Two reasons are given. A rewrite pattern that looked fine on three samples but is wrong across 400 products is "a very long afternoon of undo," while fixing the approach on three products costs nothing. A sample approval prompt from the skill begins like this:

```
Batch 3 of 17 — products 51-75, ranked by 90-day revenue

Changing:  25 titles, 25 descriptions, 61 alt texts, 25 SEO descriptions
Sample:    <3 full before-and-after pairs>
```